Unattended automation in a Sentry organization with enforced SSO normally relies on a token issued by the organization and independent of any user's session: an org auth token or an internal integration token. According to the README of the Sentry triage quickstart for Claude Managed Agents, there is a single way to hand one to the hosted server at `mcp.sentry.dev`. No organization sets or changes it, and it is identical for all of them: the header `Authorization: Sentry-Bearer <token>`.